**Operations in roadmap-update**

The roadmap-update skill in Anthropic's Product Management plugin supports five operations, and its second workflow step has Claude ask the user which one they want:

- **Add item**: put a new feature, initiative or work item on the roadmap.
- **Update status**: change the status of existing items.
- **Reprioritize**: change the order or priority of items.
- **Move timeline**: shift dates for items.
- **Create new roadmap**: build a roadmap from scratch.